**Can someone show the literal JSON for answering Claude when it called `web_search` plus my `run_command` tool?**

In the Claude Messages API this is a mixed `tool_use` response: `run_command` is a client tool you run, and `web_search` is a server tool waiting its turn. Keep the earlier messages, add an `assistant` message with the response's `content` unchanged, and finish with this user message:

```json
{
  "role": "user",
  "content": [
    {
      "type": "tool_result",
      "tool_use_id": "toolu_01PjgRJLbXrXEMZwDNYLnBqk",
      "content": "Linux demo-host 6.8.0-52-generic x86_64 GNU/Linux"
    }
  ]
}
```

Include one `tool_result` per client `tool_use` block, none for the waiting server call, and no other content. Send the same `tools` array too. If the request enables Resumable Messages (beta), follow that feature's steps instead.